The repetitive tier-1 first pass through ABC Legal's operational backlogs would otherwise fall to a person; an agent now does it and drafts tiered outreach messages each day, which a human approves. That agent is the Service-Overdue-Nudger. Agreement with the compliance team about 98% of the time, as reported in Anthropic's August 2026 customer story on the legal document delivery company's Claude Managed Agents, belongs to a different operations agent that reviews completed service jobs, called Charvis.